Suppose your team is still working through a review when a Safety Case file reaches its expiry date. In the Amazon S3 bucket you own for Enterprise Frontier Safeguards, which is in beta, the file expires anyway; an incomplete review gives it no extension. A short expiry period makes this more likely, so talk to your Anthropic account team ahead of setting one. The period comes from the setup file's `ReviewExpiryDays` value, called `review_expiry_days` in Terraform.